**Asking for a retouched product shot**

Marcus builds tools for handmade jewelry sellers. He sends a necklace photo to Claude via the Claude API and asks it to remove the cluttered background, brighten the stones and produce a matching banner picture. No picture comes back.

Claude's vision capability works in one direction: it understands images. Interpreting and analyzing a picture is within scope. Generating, producing, creating, editing or manipulating images is not, so the background removal, the brightening and the new banner are all beyond it.

Marcus splits the job. Separate image software handles the retouching and the banner. Claude takes the analysis: describing the necklace for the listing, or comparing several shots in one request. For comparisons he introduces each photo with a short text label such as `Image 1:` and `Image 2:` so the prompt can refer to them by name.